**My Python worker chained two outcomes in one session. How do I print the verdict for each without parsing events?**

Retrieve the session again and loop over its `outcome_evaluations`. With the Python SDK for Claude Managed Agents (beta):

```python
session = client.beta.sessions.retrieve(session.id)
for ev in session.outcome_evaluations:
    print(f"{ev.outcome_id}: {ev.result}")  # outc_01a...: satisfied
```

`ev.outcome_id` identifies the outcome, the rubric-graded task you started with `user.define_outcome`, and looks like `outc_01a...`. `ev.result` is the grader's verdict, a value such as `satisfied`. Because each entry carries its outcome's ID, you can tell your two outcomes apart. The SDK sets the `managed-agents-2026-04-01` beta header automatically on `client.beta.sessions.*` calls, so this request needs no extra header.